**Q: How do I make Claude Code stop right now, mid-task?**

Press `Esc`. Claude stops immediately, the tool call that was running gets canceled, and Claude waits for your next instruction. You keep the conversation, so you can redirect Claude without starting over.

There is one exception to the waiting. If you have messages queued, meaning ones you typed and submitted with `Enter` while Claude was working, Claude Code sends them next after you press `Esc`. Also keep the single press apart from the double press: hitting `Esc` twice is how you rewind to a previous state using checkpoints.